**We're moving an agent to Claude Platform on AWS and were hoping to use a Mythos model with reasoning between tool calls. What are our options?**

No Claude Mythos model is listed for interleaved thinking (reasoning between tool calls) on Claude Platform on AWS. These models have it available there, in both the Messages API and Managed Agents:

| Family | Versions |
| --- | --- |
| Claude Fable | 5.2, 5.1, 5 |
| Claude Opus | 5.6, 5.5, 5, 4.8, 4.7, 4.6 |
| Claude Sonnet | 5.6, 5.5, 5, 4.6 |
| Claude Haiku | 5.5 |

Claude Opus 4.5 and Claude Haiku 4.5 have it in beta through the Messages API, only with the deprecated extended thinking and the header `interleaved-thinking-2025-05-14`.